**Is the changelog worth reading, and should I follow its upgrade steps?**

*Question:* The new self-hosted Claude Managed Agents archive has a `CHANGELOG.md` with its own upgrade instructions. I usually treat whatever ships in the box as the final word. Should I go by that?

**Answer:** Read the file for its list of changes, but not for the procedure. `CHANGELOG.md` in the new archive covers the less common changes, so go through the entry for every release later than the one you run. Watch for security fixes that call for replacing keys.

For the upgrade steps themselves, follow the Claude Platform page "Upgrade self-hosted Claude Managed Agents". Its procedure takes the place of the one in the changelog.